**Q: Executive summary in a policy-starter draft: how long, and what goes in it?**

Three paragraphs at most. The policy-starter skill belongs to the ai-governance-legal plugin in Anthropic's claude-for-legal repository, and it drafts internal AI usage policies for attorney review. Its instructions cap the executive summary at three paragraphs and assign it three topics: what the policy does, whom it binds, and what the reader has to do before the policy takes effect. A shorter summary fits the rule, since three is a ceiling. The detailed rules appear afterward, in the policy sections the user selected during the scope interview that comes before drafting.